A machine learning platform engineer has watched teams across her company build training sets and vector stores quickly. She wants to review only the BigID security cases that concern those AI systems, without wading through every other case.

The BigID plugin for Claude has a skill with that narrower scope, `bigid-shadowai-and-ai-risk`. It triages, or sorts by priority, BigID DSPM security cases scoped to AI risk and Shadow AI. Its coverage includes credentials or regulated data sitting inside AI/LLM platforms, vector stores, model packages and training datasets. A credential sitting in one of her company's training datasets would fall within that scope. For DSPM cases in general, the same plugin offers a separate skill, `bigid-security-posture`.